A key that carries only `write:members` is not enough to make someone a `managed` member of a Claude Enterprise organization through the Admin API. For such a member, permissions are decided by groups and the custom roles attached to those groups, so the assignment needs a second scope (a permission granted to the key). That second scope is `write:rbac_groups`, held together with `write:members`.